An open-source maintainer has connected Claude Code to a GitHub server over MCP and would like a note in a log whenever Claude is about to search repositories. He assumes that external tools need some special mechanism.

They don't. In Claude Code hooks, MCP server tools show up as regular tools in tool events such as `PreToolUse`, so a `matcher` selects them by name like any other tool. The name follows the pattern `mcp__<server>__<tool>`, with double underscores. Examples are `mcp__memory__create_entities` for the Memory server's create entities tool, `mcp__filesystem__read_file` for the Filesystem server's read file tool, and `mcp__github__search_repositories` for the GitHub server's search tool.

```json
{
  "hooks": {
    "PreToolUse": [
      {
        "matcher": "mcp__github__search_repositories",
        "hooks": [
          {
            "type": "command",
            "command": "echo 'Repo search' >> ~/mcp-operations.log"
          }
        ]
      }
    ]
  }
}
```

Servers bundled in a plugin are the exception: their tool names also include the plugin name.